**Effect of leaving Cowork's Allow "Always allow" for connector tools setting off**

The Allow "Always allow" for connector tools setting is an organization setting for Claude Cowork, and it is off by default. While it is off, write-capable connector tools still work in Cowork, so members keep the use of them. What changes is the approval step: the "Allow for all tasks" option is grayed out, and members approve each task.